Two things confuse an engineer at a farm equipment dealer who is building an Amazon S3 bucket for a Claude parts-lookup assistant. She typed `eu-west-1` into the Claude Console, yet the top of the downloaded file mentions a different region. A colleague has also offered an older copy of the file.

The bucket is for customer-owned storage in Enterprise Frontier Safeguards (EFS), a beta that places a workspace's Sealed Safety Data in the customer's own cloud account. The region entered in the **Connect storage** dialog wins, so she creates everything in `eu-west-1` whatever the file's header names. The choice matters because a bucket's region can't be changed later.

She declines the colleague's copy. For a new bucket, only the file from the dialog should be run, and that file creates seven IAM roles that give Anthropic access to the bucket.